**What do the bracketed number and the quoted ID refer to?**

*First time using Claude API batches. This came back and I can't parse it:*

```text
requests[41] (custom_id='invoice-0042'): The `fallbacks` parameter is not supported for batch requests.
```

Both point at one request in your batch. `requests[41]` is its index, and `invoice-0042` is its `custom_id`. That request sets `fallbacks`, the field that configures server-side fallback, a beta feature that retries a refused request on another model. Batch requests don't support it.

The error is a 400 `invalid_request_error`, and it rejects the whole batch rather than the named request alone. Remove `fallbacks` from that request, check the others for the same field, and submit again. Any batch requests that get refused are handled by retrying them.